# Batch actions and parallel tool calls: same shape, different execution

Claude's computer use tool (the `computer_toolset_20260801` toolset on the Messages API) lets a model such as `claude-opus-5-6` request several desktop actions in a single response. That response is a *batch action*: a `content` array with more than one `tool_use` block, each naming a member tool such as `left_click`, `type` or `screenshot`. It has the same shape as parallel tool use, and the difference lies in how the application executes it.

| | Parallel tool use | Computer use batch |
|---|---|---|
| Response shape | Several `tool_use` blocks | Several `tool_use` blocks |
| Execution | Concurrent | One at a time, in `content` order |

Order matters because a later action usually relies on an earlier one. In a batch of `left_click`, `type` with `{"text": "pictures of cats"}`, and `screenshot` with `{}`, the text goes into whichever element the click focused.

That dependency shapes three other rules:

- **A failure ends execution.** When a block fails, the blocks after it are not run. Completed actions keep their normal results, and the failed one is answered with `is_error: true` and text that describes the problem.
- **Stopping does not excuse answering.** Each `tool_use` block, run or not, needs a `tool_result` with the matching `tool_use_id`, and all of them go in the next `user` message. The skipped blocks get `is_error: true` and the fixed text `Not executed: an earlier computer action in this turn failed.` A missing result makes the API reject the request with an `invalid_request_error`.
- **Approval belongs inside the iteration.** One batch can carry a multistep action through to completion within a turn. An application that has a person confirm consequential actions should therefore check before every block, not once between turns.